`ephemeral_5m_input_tokens` and `ephemeral_1h_input_tokens` are the two fields under `usage.cache_creation` in a Claude API response. They count tokens written to the prompt cache for 5 minutes and for 1 hour. The first bills at 1.25x the model's input price, the second at 2x. Because `cache_creation` can be empty, Python code should fall back to zero:

```python
cache_writes = response.usage.cache_creation
writes_1h = cache_writes.ephemeral_1h_input_tokens if cache_writes else 0
writes_5m = cache_writes.ephemeral_5m_input_tokens if cache_writes else 0
```